A protocol developer argues that one message must be legal at any time, since nothing in the dispatcher blocks it. His reviewer suspects the check was simply forgotten.

The Early Reachability Audit in the Claude Security plugin for Claude Code rules out the developer's reasoning. For each message type it records the required ordering: the earliest state in which the protocol permits processing it. That requirement is recorded with its spec section, or with the intent source it was reconstructed from, such as state enums, assertions, comments or the handling of the symmetric peer. It is never derived from the dispatch guards under test, because "a missing guard must not erase the requirement it fails to enforce".

The rule also restrains the reviewer. Where no written definition exists and the code declares no intent, Claude records the message type as unconstrained instead of inventing a requirement.